**Which page type a beta listing returns in Python**

Code that annotates the results of beta listings in the Anthropic Python SDK cannot assume one page type everywhere. Listing external keys, federation issuers, federation rules, a federation rule's workspaces, service accounts or compliance review notices gives a `SyncPageCursor`. Organization API keys and organization invites differ: calling `list` on `client.beta.organization.api_keys` or `client.beta.organization.invites` gives a `SyncPage`.

```python
client.beta.organization.external_keys.list(**params)     # SyncPageCursor[BetaExternalKey]
client.beta.organization.federation.rules.list(**params)  # SyncPageCursor[BetaFederationRule]
client.beta.compliance.review.notices.list(**params)      # SyncPageCursor[BetaComplianceReviewNotice]
client.beta.organization.api_keys.list(**params)          # SyncPage[BetaAPIKey]
```